Existing stream-handling code that listens for `content_block_start`, then a run of `input_json_delta` events, then `content_block_stop` already covers every event type for tool input in the Claude API, buffered or not. Removing the buffering makes the first fragment show up immediately and makes the fragments longer. It also alters the validation guarantee, because parameters are no longer held back and validated before they are sent. The tool-level setting that brings these changes is `eager_input_streaming: true`.